**Advisors whose Opus coverage stops at version 4.6**

Claude Opus 4.6 is the only Opus executor that two particular advisors can guide through the Claude API's beta advisor tool, where the executor is the request's `model` and the advisor is the tool's `model`. Claude Opus 4.7 and Opus 4.8 already fall outside their range. Besides Opus 4.6, they are valid for Claude Haiku 4.5, Haiku 5.5, Sonnet 4.6 and Sonnet 5, and for no further executor. Those two advisors, each able to advise the other, are `claude-haiku-5-5` and `claude-sonnet-5`.